**`SELF_HOSTED_RUNNER_HOST_CONFIG_DIR` and the `mcpServers` snapshot**

`SELF_HOSTED_RUNNER_HOST_CONFIG_DIR` changes the directory from which a Claude Code self-hosted runner reads `.claude.json`. Without it, the runner uses the host's file, which sits next to `~/.claude/` and not inside it. At startup the runner snapshots that file's `mcpServers` key and seeds only that key into each session's isolated config, dropping account state and project history. Pointing the variable at an empty directory therefore disables MCP seeding. Self-hosted environments are in public beta on Team and Enterprise plans.